Resumable Messages, a beta feature of the Claude Messages API, requires a resuming request (one that continues a turn with a resumption token) to leave most of the request untouched. Any field that is not on the short changeable list, which includes `max_tokens` and `stream`, keeps its value. The beta headers, the user profile and the complete blocks stay the same too. There are exceptions: the latest `container` ID, and the changes described for combining Resumable Messages with other features and for refusals and fallback.